An internal auditor reviewing agent-written changes wants to know what proves the work was checked, and where she can find that proof later. Anthropic's AI-native SDLC playbook answers this for its feedback-loop play, where Claude verifies its own work before a person sees it. The evidence is the literal output of `make test`, the build log, or the screenshot diff that Claude ran and pasted, which means it comes from the toolchain. It is logged in two places. The first is the session transcript, which the OpenTelemetry export forwards to the organization's observability stack. The second is the pull request's check run, visible to both the reviewer and any later auditor. Approval rests with the code owner reviewing the PR, who can concentrate on intent and risk because the mechanical evidence is already attached.